Removing a model from `inferenceModels`, the model list of Claude Desktop on third-party (3P), can move existing work to a different region or gateway route. In version 20.10192.0 or later, the app looks for a listed model of the same family that is the same version or newer. It prefers an ID with the same region or route parts around the model's name, such as `eu.anthropic.`, but this is only a preference. The app can also switch to an ID whose parts match those of the first entry in the list, and it doesn't ask the user.